A grocery chain's data pipeline pulls Claude conversations from both cloud runs and employee laptops, and it pushes every call through the same pair of home-made throttles. The developer suspects that the laptop half is being held back by a limit that was never meant for it.

In the Compliance API for Claude Enterprise, the two session families are metered differently. Remote session endpoints, under `/v1/compliance/apps/sessions/remote`, are subject to a second request budget. The three local session endpoints are not:

- `GET /v1/compliance/apps/sessions/local`
- `GET /v1/compliance/apps/sessions/local/{session_id}`
- `GET /v1/compliance/apps/sessions/local/{session_id}/messages`

These count only against the shared Compliance API rate limit. The pipeline can therefore reserve its second throttle for remote calls. Local calls still need the first throttle, because the shared limit continues to apply to them.